**`tool_configs` / `toolConfigs`: fields for the `tools` entry**

`tool_configs` in the Python SDK, `toolConfigs` in the TypeScript SDK, is the constructor option that puts fields on a toolset's entry in the request's `tools` list. `cache_control` is one such field. It works on Claude's beta browser toolset and on its beta computer toolset. Don't confuse it with `configs`, whose only job is to set which members, meaning the toolset's individual tools, are enabled.